**Questions and answers: where reviewers of anthropic-sdk-java hold back**

REVIEW.md, the review instructions of the Anthropic SDK for Java repository, lists both Important findings and things not to report.

*Should a reviewer ask for a runtime check on an API response?*
No. A missing response check, a missing runtime type check of input the caller's types cover, and missing client-side validation all go unreported, and none should be proposed as an idiom or for robustness.

*Are there exceptions?*
There are two: a value that decides a security or permission question, and reading into an error body that may not be an object, where that read would otherwise throw. Fields read from that body still pass through as-is.

*What if the author adds such a check?*
A new runtime check of a response (a model's tool input included) or of typed caller input is Important where the code could go on without it. Being more robust or idiomatic is no defense, nor is a clearer error for a value that would fail anyway. Besides the two exceptions above, null checks on optional values are exempt, as is a tool runner parsing a model's tool input into the tool's declared type.

*What about values the SDK doesn't recognize?*
Code that fails on an enum member, union variant or field unknown to this version is Important.

*What else stays out of a review?*
Reviewers skip what an application can do to its own process, credentials or telemetry. The repository's own rules also excuse a `System.err` warning that ignores the log level, a helper using the default `jsonMapper()` over the client's `jsonMapper` option, and a test using `@Isolated` where the Tests section of `CLAUDE.md` asks for a `@ResourceLock`.